Designing a database table for a school district's agents, Amara needs to know what comes back once an agent is created, so that she can choose columns before writing any code.

A successful (200) response from Create Agent, `POST /anthropic/v1/agents`, in the Claude Managed Agents beta on Amazon Bedrock is an object with `"type": "agent"`. It identifies the agent with `id` (such as `agent_011CZkYpogX7uDKUyvBTophP`), `name`, `description` and `resource_arn`. Its history appears in `created_at`, `created_by`, `updated_at`, `archived_at` and `version`, which is 1 for a new agent. The configuration is in `model`, `system`, `tools`, `skills`, `mcp_servers`, `multiagent`, `metadata` and `execution_identity`, the IAM role that sessions can take when they name none. Amara should let several columns be null: `archived_at` is null if the agent is not archived, `multiagent` when it is single-threaded, and `description` and `system` until they are set.